**Q: Anything required besides setting `fallbacks` to "default" on the Claude API?**

Yes, a header. The `"default"` mode of the `fallbacks` parameter requires this one:

```
server-side-fallback-2026-07-01
```

The mode is part of server-side fallback, in which the Claude API itself retries a declined request on another model instead of leaving the retry to your code. Server-side fallback was in beta as of July 24, 2026, when Anthropic announced the mode. Note that the date in the header name, 2026-07-01, differs from that announcement date. With the header and the `"default"` setting in place, the API retries a declined request on the model Anthropic recommends for its refusal category, and the refusal stands where no fallback is recommended.